The `-v1` suffix appears for the last time in an Amazon Bedrock model ID with Claude Opus 4.6:

```text
anthropic.claude-opus-4-6-v1
```

Anthropic dropped the suffix starting with Claude Sonnet 4.6, whose Bedrock ID is `anthropic.claude-sonnet-4-6`. Later Bedrock IDs, such as `anthropic.claude-opus-4-7` for Claude Opus 4.7 and `anthropic.claude-opus-5` for Claude Opus 5, also end at the version number with no suffix attached.